The software behind a museum audio guide asks Claude to describe paintings for visitors. Each artwork sits on a public image server, so the code simply hands Claude a link. Partner museums now want to run the guide through their own cloud accounts, and the developer needs to know where links will still work.

Claude's vision feature offers three source types for an `image` content block: base64-encoded data in the request body, a URL, or a `file_id` from the Files API. Three platforms accept only the first:

- Amazon Bedrock
- Amazon Bedrock (bedrock-runtime)
- Claude Models on Google Cloud (Google managed)

For a partner on any of these, the backend fetches the painting itself, encodes it as base64, and embeds it in the request with the `base64` source type in place of `url`. Uploading to the Files API is no workaround, since `file_id` sources are excluded there too.